`claude_code_self_hosted_orchestrator_pool_pending_sessions`, the total sessions waiting on a runner for the environment, is the series to feed an HPA or KEDA scaler when autoscaling Claude Code self-hosted runners on queue depth; `queue_pending_sessions` is not. Capacity scaling instead uses the ratio of the runner's `claude_code_self_hosted_runner_active_sessions` to `claude_code_self_hosted_runner_capacity`. Filter the query per instance with the condition below, so that a disconnected orchestrator replica's stale value doesn't reach the scaler. Self-hosted environments are in public beta on Team and Enterprise plans.

```
claude_code_self_hosted_orchestrator_connected == 1
```